**Q: Am I stuck with the newest Opus on Claude Managed Agents, or can an agent run on Haiku or a 4.x model?**

You have twenty models to choose from in the Claude Managed Agents beta, including two Haiku models and several 4.x models. Grouped by family, the supported IDs are:

```text
Fable:  claude-fable-5-2, claude-fable-5-1, claude-fable-5
Mythos: claude-mythos-5-2, claude-mythos-5-1, claude-mythos-5,
        claude-mythos-preview
Opus:   claude-opus-5-6, claude-opus-5-5, claude-opus-5,
        claude-opus-4-8, claude-opus-4-7, claude-opus-4-6,
        claude-opus-4-5-20251101
Sonnet: claude-sonnet-5-6, claude-sonnet-5-5, claude-sonnet-5,
        claude-sonnet-4-6
Haiku:  claude-haiku-5-5, claude-haiku-4-5-20251001
```

Two of the IDs carry a date suffix, `claude-haiku-4-5-20251001` and `claude-opus-4-5-20251101`, so copy those in full. The model is part of the agent's definition, and in the Python SDK you pass it as `model` to `client.beta.agents.create`.